# Questions and answers: checking a deck with the pptx skill

These answers concern the pptx skill in Anthropic's GitHub repository anthropics/skills, a folder of instructions and scripts that Claude loads for PowerPoint work. Its image workflow is:

```bash
python scripts/office/soffice.py --headless --convert-to pdf output.pptx
rm -f slide-*.jpg
pdftoppm -jpeg -r 150 output.pdf slide
ls -1 "$PWD"/slide-*.jpg
```

**Which paths should Claude give the view tool?**
The ones that `ls -1 "$PWD"/slide-*.jpg` prints. That command lists the rendered images as absolute paths, and the skill says to pass them directly to the view tool.

**A slide was edited, but its image looks unchanged. What was missed?**
The images are made from the PDF, so a new PDF has to be generated from the edited `.pptx` before `pdftoppm` can show the change. For this reason the skill has Claude repeat all four commands after fixes.

**Could an image from an earlier render get mixed in?**
Preventing that is the purpose of `rm -f slide-*.jpg`. Placed ahead of `pdftoppm`, it removes stale slide images from prior runs.

**Images cover the visual check. What supports the other required checks?**
The content check uses `scripts/slide_text.py`, and the file check uses `scripts/office/validate.py`. The skill lists four pip packages for its slide_text, thumbnail, clean and validate scripts: `python-pptx`, `Pillow`, `defusedxml` and `lxml`.